Before quoting a price, a small agency's technical lead needs to see everything the Windows meeting library can control, and then find the file that describes the one feature his client cares about.

The SDK architecture guide in the partner-built Zoom plugin, in Anthropic's knowledge-work-plugins repository, names two places. All available controllers, the objects that expose meeting features, can be browsed in `SDK/x64/h/meeting_service_interface.h`, at lines 1103-1314. Each feature's own header is in `SDK/x64/h/meeting_service_components/`, where files follow the naming form `meeting_[feature]_interface.h`, for example `meeting_audio_interface.h` and `meeting_chat_interface.h`.

The guide is based on Zoom Windows Meeting SDK v6.7.2.26830, so he should compare that version with his own copy before relying on the line range. His route is to scan the controller list, pick the feature, open its header in the components folder, and follow the guide's universal pattern from there.